Restricting Claude Code self-hosted runners on Kubernetes to the self-hosted Agent Proxy (public beta) works only when two cluster conditions hold. First, the network plugin must enforce ingress and egress policies, over IPv6 too; a cluster where pods get only IPv4 addresses is no exception, and you can confirm it by putting the node's IPv6 addresses into the egress check script. Second, no other policy may grant those pods wider access, since allowances from several policies accumulate, so delete any that does. The object that relies on both conditions is the runner egress rule's NetworkPolicy, named `claude-runner-egress`.